Can Claude Opus 4.5 produce a 300k-token output in a batch? It does not appear among the models that have this beta capability. Those models are Claude Haiku 5.5, Claude Sonnet 4.6, Claude Sonnet 5, Claude Sonnet 5.5, Claude Opus 4.6, Claude Opus 4.7, Claude Opus 4.8, Claude Opus 5 and Claude Opus 5.5. With any of them, the larger limit applies on the Message Batches API, not the synchronous Messages API, and it requires this beta header:

```
output-300k-2026-03-24
```